Which package should a Java developer import from to give a Claude API request the memory tool? The answer is the non-beta one, `com.anthropic.models.messages`, and not `com.anthropic.models.beta.messages`. The request likewise uses `client.messages()`. The class to look for there is `MemoryTool20250818`, and in the Java SDK it joins the request's tools through a single call:

```java
.addTool(MemoryTool20250818.builder().build())
```